The ppt-template-creator skill in Anthropic's anthropics/financial-services repository generates a SKILL.md that states the template's width, height and number of layouts. A Key Layouts table lists each layout's index, name and use. Each layout also gets a Placeholder Mapping table with idx, type, position and use, and exact positions (x, y coordinates) are required there. A Content Area Boundaries section follows. The generated description says to use the skill for company-branded pitch decks, board materials or client presentations.